The `max_iterations` setting bounds the iterate, grade, revise loop of an outcome in Claude Managed Agents (beta). It is an integer on the `user.define_outcome` event and may be left out, in which case the value is 3. The highest value allowed is 20. This Python event sets it to 5:

```python
{
    "type": "user.define_outcome",
    "description": "Build a DCF model for Costco in .xlsx",
    "rubric": {"type": "text", "content": RUBRIC_MD},
    "max_iterations": 5,
}
```